**How to check an LLM gateway for Claude Code features that go missing without an error**

Several Claude Code features degrade or stay off behind a gateway while requests still succeed. Work through these four checks after putting a gateway in place.

1. **Compare the `anthropic-beta` header on both sides of the gateway.** It should leave exactly as it arrived. Extended context and interleaved thinking depend on beta headers only and add no body field. When the header is stripped, the upstream never receives the capability request and both features are silently unavailable.

2. **Read `usage` across a few turns.** High `input_tokens` with little or no cache activity means prompt caching is broken and the conversation is billed as uncached input every turn. Caching involves no beta header. It relies on `cache_control` markers that Claude Code attaches to `system` blocks and `messages` entries, including mid-conversation `role: "system"` entries. Forward each marker unchanged, and don't flatten block-form `system` or message content into plain strings.

3. **Confirm that the gateway exposes `count_tokens`.** Token counting uses that endpoint and has no beta pairing. Without it, Claude Code estimates from character counts and `/context` shows approximate numbers. On a Claude apps gateway, Anthropic's self-hosted gateway, Claude Code can send a billed request to get the count instead. Exposing the endpoint gives exact counts.

4. **Decide whether developers need fine-grained tool streaming.** It is a default reserved for direct connections, so any custom base URL leaves it off. Developers turn it on for gateway traffic with `CLAUDE_CODE_ENABLE_FINE_GRAINED_TOOL_STREAMING=1`.